**Q: I fixed the block-adding calls on `MessageCreateParams` for Claude's Java SDK v3. Surely token counting and batch requests kept the old names?**

They didn't. The renames in v3 (API version `2026-10-21`) apply to the builders of four classes: `MessageCreateParams`, `StructuredMessageCreateParams`, `MessageCountTokensParams`, and `BatchCreateParams.Request.Params`.

For methods that take a list of user or assistant content blocks, beta and non-beta code now use the same name:

| v2 | v2 beta | v3 |
| --- | --- | --- |
| `addUserMessageOfBlockParams` | `addUserMessageOfBetaContentBlockParams` | `addUserMessageOfContentBlockParams` |
| `addAssistantMessageOfBlockParams` | `addAssistantMessageOfBetaContentBlockParams` | `addAssistantMessageOfContentBlockParams` |

Your token-counting code and your Message Batch request code therefore need the same edits that you made to message creation.